To give a Managed Agents agent a custom skill, take the ID that the skill has in the Claude Platform Skills API and include it in the agent definition when calling `agents.create()`. In the TypeScript SDK, with the example ID `"skill_abc123"`:

```ts
const agent = await client.beta.agents.create(
  {
    name: "Financial Agent",
    model: "claude-opus-5-6",
    system: "You are a financial analysis agent.",
    skills: [
      { type: "custom", skill_id: "skill_abc123", version: "latest" },
    ],
  }
);
```

The ID goes in the `skill_id` field, next to `type: "custom"`. The `version` field is optional and defaults to `"latest"`.